**Reply's back and it looks fine. What bookkeeping do I owe before the next turn of my message thread?**

Three updates, made only after a turn succeeds and isn't a refusal (`stop_reason == "refusal"`). In hand-written Python for Claude Messages API message threads (beta `message-threads-2026-08-12`), add the messages you just sent to your local history, append Claude's reply as an assistant message using `reply.content`, and store `reply.id` as the id that the next continue request names:

```python
history.extend(new_messages)
history.append({"role": "assistant", "content": reply.content})
previous_id = reply.id
```

Timing matters because `history` is what a replay sends when a thread can't be continued and the full conversation goes into a new one. Recording only at this point keeps failed turns out of those replays.